Who executes a tool shapes how you define it for the Claude API. For a tool you wrote and run yourself, such as `run_command`, you supply a `name`, a `description` and an `input_schema` for its arguments. For a server tool that the API runs, you supply its versioned `type` and its `name`:

```json
{"type": "web_fetch_20250910", "name": "web_fetch", "max_uses": 5}
```

Nothing forces you to separate the two kinds; they sit side by side in the request's `tools` array.